To end up with the 10 best chunks for a query, the reranking pipeline in the Claude Cookbook's contextual retrieval guide for RAG (September 13, 2024) begins by fetching 100, ten times the number required. Every candidate then receives a relevance score, and the k with the highest scores are kept as the final results. The Python code expresses the surplus as `k * 10` and the cutoff as `top_n=k`. The model that produces the scores is `rerank-english-v3.0` from Cohere.

```python
co = cohere.Client(os.getenv("COHERE_API_KEY"))
rerank_response = co.rerank(
    model="rerank-english-v3.0", query=query, documents=documents, top_n=k
)
```